A chemistry teacher, Mr. Okafor, has several explanations of reaction rates from Claude and must choose one for his fifteen-year-old students. His habit is to pick the shortest, which he suspects is a poor method.

Claude Academy's AI Fluency Framework Foundations course gives him better questions under Product Discernment, the skill of evaluating the quality of what an AI outputs. For comparing Claude's explanations of a topic, the course suggests asking:

- Which explanation contains the most accurate information?
- Are there any factual errors or misconceptions?
- Is the level of detail appropriate for someone learning about this topic?

Mr. Okafor ranks the versions by accuracy first, marks any statement that is wrong or that repeats a misconception, and then weighs whether the depth is right for beginners.